Some changes have a tight `spec.md`, a small blast radius, and existing test coverage; Claude Academy's AI-native SDLC playbook calls this routine work. How such work is run changes as four guardrails mature: a `CLAUDE.md` that has been tuned, policy encoded in skills, unsafe actions blocked by hooks, and tests that Claude is able to run. As they mature, the default for these changes becomes the Claude Code mode that skips the prompt on each edit, auto mode.